Partway through diagnosing failed prints, a 3D-printer troubleshooting agent needs to hand the hobbyist a few lines of machine code to paste in exactly. The app shows running commentary from Claude Sonnet 5.5, but what appears is a paraphrase.

That commentary comes from progress-update `thinking` blocks, which give the user a summary of each note the model writes between tool calls. A summary is the wrong carrier for a code snippet, or for a question the model needs answered.

For exact text during a long turn, the developer gives Claude Sonnet 5.5 a tool for sending the user a message, and instructs the model to use it only for content of that kind. The tool is declared in the session's first request, even if most sessions never need it, so the `tools` list doesn't change later.